The mid-conversation `role: "system"` message in the Claude API is the prompt-injection-safe replacement for the `<system-reminder>` pattern, in which operator instructions are embedded as text in a user turn. For prompt caching, the two have the same profile. They differ in trust: `role: "system"` is the non-spoofable operator channel, while text in user or tool content can be forged by anything that writes to user-visible input. The system role inside `messages[]` requires a supporting model and platform.